The ISV admin automation service is the second scenario in the rivet-sdk skill of the partner-built Zoom plugin in anthropics/knowledge-work-plugins, with ISV standing for independent software vendor. It uses the Rivet modules `UsersS2SAuthClient` and `MeetingsS2SAuthClient`, and `AccountsS2SAuthClient` is an optional addition. The service authenticates with S2S OAuth, the server-to-server form of OAuth.